**Will my existing `ant apply` files work on Amazon Bedrock, or do I need a separate set?**

The same files work for agents and memory stores. On Amazon Bedrock, the `ant apply` command of the Claude Platform CLI manages those two kinds of resource from the files that you use elsewhere. Its requests go where the `beta:bedrock:*` commands go, which is `https://bedrock.{region}.amazonaws.com/anthropic` unless you replaced the URL with `--bedrock-base-url`.

The limit is in four resource types that Bedrock doesn't have: skills, environments, vaults and deployments. `ant apply` stops when it reaches one of them, so leave those out of what you apply on Bedrock.